`GetEnvironment` is an IAM action on Claude Platform on AWS that reads a Claude Managed Agents environment and also permits viewing that environment's work. Three work routes map to it:

```text
GET /v1/environments/{id}/work
GET /v1/environments/{id}/work/{work_id}
GET /v1/environments/{id}/work/stats
```

The remaining `GET` work route, `/v1/environments/{id}/work/poll`, falls outside this action and is authorized by `ProcessEnvironmentWork`.